**Annotated diff: a custom Compose file moving off 0.15.0 or earlier (self-hosted Claude Managed Agents)**

An operator added a Compose file with two mounts to a deployment on 0.14.0. Upgrading from 0.15.0 or earlier on Docker Compose requires edits to such files, or the server can't find what they mount. The diff shows the copy for the new release.

```diff
 services:
-  cma-onprem:
+  cma-server:
     volumes:
-      - ./bin:/etc/cma-onprem/bin
+      - ../bin:/etc/cma-server/bin
-      - /run/cma-onprem/extra:/run/cma-onprem/extra
+      - /run/cma-onprem/extra:/run/cma-server/extra
```

*Service name.* Later releases call the server's service `cma-server`, so your own Compose files must use that name.

*First mount.* The new release keeps its Compose files one level down, in `compose`. A relative path such as `./bin` therefore becomes `../bin`, which points at the same directory from the new location. The container side moves from `/etc/cma-onprem/` to `/etc/cma-server/`.

*Second mount.* In a `volumes:` line, the container path follows the first colon, and that is the part that changes from `/run/cma-onprem/` to `/run/cma-server/`. The host path keeps `cma-onprem`. Renaming it makes Docker mount an empty directory, so a blanket search and replace is unsafe here.

*Other files.* The same container paths need updating wherever they appear in the new `.env` and `compose.config.yaml`.

*Going back.* If this operator rolls back to 0.14.0, commands must use that release's names. The Compose service is `cma-onprem`, as on every release up to 0.15.0, and the `cma-server-admin` command is `cma-onprem-admin`, as on every release up to 0.14.0.